**Q: SSO first and provisioning a few months later, or both together? This is for Claude.**

Together, if possible. When you set up single sign-on (SSO) for a Claude or Claude Console organization, the recommendation is to implement SSO and provisioning features at the same time. Provisioning is how users get added to your organization, and you choose the method once SSO is configured. Invite only and JIT provisioning are available to Team plans, Enterprise plans and Console organizations. SCIM provisioning is limited to Enterprise plan organizations and eligible Console organizations, and a Console organization merged with a Team plan's parent organization doesn't have access to SCIM.